**Q: Our sync job polls `updated_at` on Plugin objects to catch any change. It missed an installation setting edit yesterday. What does that timestamp track?**

In the Plugins API for Claude Enterprise, `updated_at` is an RFC 3339 timestamp tied to versions. It moves when the served version (the one claude.ai serves to members) changes, which includes pinning an unpinned Plugin to the version it already serves. It normally moves on a new version as well.

A change to the Plugin's installation settings or shares does not move it, which explains your miss. There is also a timing exception: a version saved in claude.ai that waits for its content scan moves `updated_at` when it becomes the served version, and not necessarily when it is stored.